A developer scoping a real Model Context Protocol (MCP) project will usually write one side of the connection: either an MCP server, or an MCP client that lets application code talk to a server. Implementing both in the same project is not the norm. A project that does contain both is the one in the Claude Academy course "Introduction to Model Context Protocol", which pairs them purely to show how a client and server cooperate.